**The Anthropic account team's part in an EFS eligibility check**

The Anthropic account team helps a platform in two ways when it confirms that an end customer qualifies for Enterprise Frontier Safeguards (EFS) on Amazon Bedrock. First, the team has a script for the check, in which the platform downloads Anthropic's eligibility list to its own systems and looks for the end customer in it. Second, the team is the contact when the end customer isn't on the list. A platform here means a company that serves Claude to its own customers.